**Q: I've heard one tool per API endpoint is a bad pattern for a big agent. True?**

True, according to Anthropic's October 2026 guidance on single-loop agents. It recommends grouping tools by user intent instead of one tool per API, because tool choice tends to degrade once you exceed 30-50 tool definitions in the system prompt. It also recommends tool search with deferred loading, so tools are fully loaded only when needed. As for when a tool is appropriate at all, Anthropic says MCP (Model Context Protocol) tools fit when the agent needs to take an action, read live data from a system, or return a result in a fixed shape.